**Q: A colleague insists that computer use needs every screenshot resized to one exact size before Claude Sonnet 5 can work with it. Our test machines have all sorts of displays. Is she right?**

No single size is required. Computer use, the capability in which the model operates a user interface from images of the screen, works across resolutions on Claude Sonnet 5. What exists is a ceiling: the maximum resolution is 2576px / 3.75MP (megapixels). Displays whose captures fall within that limit are in the supported range, so the machines to check are the ones that produce larger images. If you decide to standardize for cost reasons, Anthropic's internal computer use testing found that 1080p images give a good balance of performance and cost.